**Q: I was told Claude tool arguments have to be flat, so I planned separate `repeat_frequency` and `repeat_count` fields. True?**

They don't have to be flat. A Claude tool's `input_schema` is JSON Schema and can nest one object inside another. The `create_calendar_event` tool in the Claude Platform tutorial "Build a tool-using agent" groups both settings in an optional `recurrence` field, shown here in Python:

```python
"recurrence": {
    "type": "object",
    "properties": {
        "frequency": {"enum": ["daily", "weekly", "monthly"]},
        "count": {"type": "integer", "minimum": 1},
    },
},
```

The inner `frequency` takes one of three listed values, and `count` is an integer of at least 1. The field is optional because `recurrence` is absent from the schema's top-level `required` list.